Wall-clock time for the whole job is the wait that usually matters when a Claude workload is a job with a finish time. The measurement has a condition: it is taken at production's concurrency, meaning the number of requests that production runs at once. The `/claude-api latency-optimize` workflow uses this as its default for such jobs and states it as an assumption.